Adding up how much space a Claude project's attachments take, a finance team's automation developer finds that some entries have no size, no checksum and a generic content type. He wonders whether those files are broken.

In the Claude Compliance API's List project attachments response, those values are what appears when nothing was recorded. On a `ProjectFile`, the object for a binary file, `md5` (a lowercase hex MD5), `mime_type` and `size_bytes` all describe the file's preferred downloadable variant. When a value is not recorded, `md5` and `size_bytes` are null, and `mime_type` falls back to `application/octet-stream`. The list is not the final word on these three fields: the per-file `/metadata` endpoint gives the authoritative values. His totals should handle nulls and consult `/metadata` wherever the exact figure matters.